A `400` response with no error code, returned when Terraform tries to remove a Claude Tag channel, means the channel has a setting that stops the API from removing it. Turning Claude off in the channel doesn't help. Stop managing the channel in Terraform, then ask an organization owner to remove it in claude.ai. The Claude Tag API is in beta and available to Claude Enterprise organizations only.